**Hi, first time touching this. I have a `wrkspc_` string and a compartment ID for my workspace on Claude Platform on AWS. How do I build the workspace's full ARN from these?**

Use the `wrkspc_` string, which is the workspace ID, and leave the compartment ID out. A full workspace ARN on Claude Platform on AWS follows this pattern:

```text
arn:aws:aws-external-anthropic:<REGION>:<AWS_ACCOUNT_ID>:workspace/<WORKSPACE_ID>
```

Fill in the region, the ID of the AWS account that hosts your organization, and the workspace ID after `workspace/`.

In a key policy for customer-managed encryption keys (CMEK), the two identifiers have different places. Full workspace ARNs go in the `aws:SourceArn` value when you restrict the key to listed workspaces for every call. Compartment IDs go in the `StringEquals` entry for `kms:EncryptionContext:anthropic:compartment_uuid`.